Not every verdict that Claude gives an agent during the audit step of Anthropic's single-agent-loop-kit rests on equal evidence. Some are guesses awaiting confirmation from the owner, and these are labeled `low`. Others are shown by just the code or just the traces, or depend on inferred traffic, and these are labeled `medium`. Verdicts visible in both code and traces are labeled `high`. The label goes in the `confidence` column of `single-loop/inventory.tsv`.